Before sellers can sign in to two of the connectors that come with Anthropic's knowledge-work-plugins sales plugin, an admin at their organization has to enable each of them in Claude. For one of the two, that step also involves setting up the organization's own Salesforce app. The connectors with this requirement are Salesforce and Microsoft 365, the latter covering Outlook, Teams and SharePoint.